# Support reply: "Circular $ref detected" after enabling calls from code

**Customer report.** "Our `update_employee` tool worked on the Claude API with `claude-opus-5-6`. We added `code_execution_20260120` to its `allowed_callers`, and now the request returns a 400."

**Reply.** The `invalid_request_error` containing `Circular $ref detected` points to the tool's `input_schema`. Your `manager` property uses `$ref` to point back at the employee schema itself, which forms a reference cycle. Listing a code execution tool version in `allowed_callers` turns on programmatic tool calling, where Claude invokes the tool from code in a code execution container. A custom tool with a recursive `$ref` cannot be enabled for that. Direct tool calling accepts the identical schema, which explains why nothing failed before.

You have three ways forward.

*Leave the schema alone.* Delete `allowed_callers` from this tool, or set it to `["direct"]`. Your remaining tools can stay programmatic in the same request.

*Unroll the recursion.* Write out a fixed number of levels, and use the innermost `description` to cover anything deeper:

```json
{
  "type": "object",
  "properties": {
    "name": { "type": "string" },
    "manager": {
      "type": "object",
      "properties": {
        "name": { "type": "string" },
        "manager": {
          "type": "object",
          "description": "Same shape again: name, plus an optional manager at any depth."
        }
      }
    }
  }
}
```

*Flatten the property.* Put a bare object where the reference was, and state the shape in words:

```json
"manager": {
  "type": "object",
  "description": "An employee record with a name and, optionally, its own manager."
}
```

Either rewrite removes the cycle, so the tool can keep `code_execution_20260120` in `allowed_callers`. Choose the first option if Claude's code has no need to call this tool.